**How to work across repositories in Claude Code on the web**

These steps rely on improvements that Claude Code 2.1.334 brought to cloud sessions on December 1, 2026.

1. **Find out what you can add.** Ask Claude in the cloud session which repositories are available to add. The release allowed that list to include GitHub Enterprise Server repositories, but only once you had connected your account there.

2. **Review each repository in turn.** In a session with several repositories, open the Changes pane. It began naming the repository and could switch to another one.

3. **Comment on the diff.** Diff comments started to tell Claude which repository they referred to. This happened usually, not always.

4. **Return to a session that isn't running.** Select a file link in the chat, or Open file in the Changes pane. Both gained the ability to start the session first and then open the file.

5. **Check scheduled runs.** The scheduled task list could mark a cloud task's last run as failed, not run or needing input, and History could give the reason for a failure. Most cloud runs linked back to their task, whose page labeled a connector that was removed or needed connecting.

Administrators saw related changes in the same release. The Default environment list was grouped under Anthropic-hosted and Self-hosted headings. In a self-hosted environment's admin details, the row of any session opened to reveal its ID and any runner, and revoking the token of a self-hosted session or runner produced a message confirming the revocation.